**Returning to a helper that already did the groundwork**

A coordinator in a Claude Managed Agents (beta) multiagent session has a helper agent extract figures from a spreadsheet, then later wants one of those figures explained. The helper can be asked directly, since its earlier exchange is still in its history. It answers with the model, system prompt, tools, MCP servers and skills defined in its own agent config. Both properties belong to the helper's thread, the persistent event stream that each agent in the session runs in.